# Questions and answers: reducing mistakes in Agent Skills that edit documents

Agent Skills are folders of instructions and scripts that Claude uses in a code execution environment. These questions concern Skills that change files such as PDF forms.

**How can Claude understand a form's layout?**
Render the input as images and let Claude look at them. A script written by the Skill's author, invoked as `python scripts/pdf_to_images.py form.pdf`, converts the PDF. Claude then examines each page image, where its vision capabilities reveal field locations and types.

**How can errors be stopped before they reach the document?**
Use plan-validate-execute, in which Claude writes a structured plan and a script checks it ahead of execution.

**Why does a separate plan help?**
Validation exposes problems while nothing has been applied yet. The script's verdict is objective and machine-verified. Claude is free to rework the plan without touching the original files, and the resulting error messages identify particular problems.

**Which jobs call for the pattern?**
It suits four kinds of work: batch operations, destructive changes, tasks with complex validation rules, and high-stakes operations.

**What should the validator say when it finds a fault?**
It should be verbose and specific enough for Claude to fix the issue. A good message reads "Field 'signature_date' not found. Available fields: customer_name, order_total, signature_date_signed". It states which reference failed and shows the names that would be accepted.